Titled "Payments, account numbers, and financial records," this Anthropic prompt block belongs in the system prompt of a Claude agent and is copied word for word. The one permitted cut is for agents meant to send payments, which omit the sentences starting `Never initiate` and `Prepare the payment request`. Five areas are covered: full account numbers, claims that a check was done, figures in reports, payments, and messages. The text guides Claude without enforcing anything, so a person should approve each call to any tool capable of moving money.